Hana is rolling out an AI coding tool to three product teams next week. She wants one screen that shows who is using it and roughly what it costs, and she has no time to design charts.

The Claude Code Monitoring template fits her deadline. It is a ready-made Google Cloud Monitoring dashboard that takes the OpenTelemetry metrics exported by Claude Code and turns them into a single view of adoption, coding activity, and token usage and estimated spend. With it, Hana can track usage and costs by user and by model while Claude Code on Google Cloud spreads across the teams. She copies the template directly from within the Cloud Monitoring console. The spend figures on it are estimates drawn from Claude Code's telemetry.